**How can I tell, before writing any code, whether my company has to request access to organization webhooks on the Claude API?**

Check what your organization is set up for. If HIPAA readiness is enabled, this beta feature isn't available to it. Otherwise, the deciding question is whether it can use customer-managed encryption keys. An organization that can use them has organization webhooks already and needs to request nothing.

Every remaining organization gets access by contacting its Anthropic account team. That group includes one that has customer-owned storage and nothing more, even though storage events are among the events that organization webhooks carry.

You'll also see the state in practice: as long as the feature is off for your organization, Admin API requests to manage webhook endpoints under `/v1/organizations/webhooks` return a `404`.